**The library cataloging agent and a header that doesn't help**

A town library has an agent that operates its old desktop catalog program through the Claude API's computer use tool, entering donated books one by one. The volunteer developer moves the agent to Claude Opus 5.5 and keeps the tool type `computer_20251124`. The request fails with a 400 `invalid_request_error` whose message starts with:

```text
'claude-opus-5-5' does not support tool types: computer_20251124.
```

He suspects the beta header and confirms that the one for this tool version is present. The header is not the cause. A computer use tool version that the model doesn't accept gets a 400 even with that version's beta header, and Claude Opus 5.5 on the Claude API doesn't accept `computer_20251124`. He has to send a version that the model supports. The error lists the accepted types after `Did you mean one of`.